Before approving a model change, the founder of a product-description generator for online shops asks for next month's estimate. The service uses about 5 million uncached input tokens and 2 million output tokens a month on Claude Opus 5.5.

Claude Fable 5.2 is priced at $8 USD per million input tokens and $40 USD per million output tokens. Claude Opus 5.5 is $4 and $20. At equal token counts, the month costs $20 + $40 = $60 on Claude Opus 5.5 and $40 + $80 = $120 on Claude Fable 5.2. Prompt cache reads don't rise with the move: they're $0.20 USD per million tokens on these two models. That figure isn't universal, since cache read prices differ by model; Claude Mythos 5.1's is $0.25. Token counts can shift too, because the two models default to different effort levels.